**How to add a confirmation step to a TypeScript MCP tool**

Elicitation is the MCP (Model Context Protocol) feature that lets a tool ask the user for structured input during a call. The `build-mcp-server` skill in Anthropic's `mcp-server-dev` plugin gives this canonical TypeScript pattern:

```typescript
server.registerTool("delete_all", {
  description: "Delete all items after confirmation",
  inputSchema: {},
}, async ({}, extra) => {
  const caps = server.getClientCapabilities();
  if (caps?.elicitation) {
    const r = await server.elicitInput({
      mode: "form",
      message: "Delete all items? This cannot be undone.",
      requestedSchema: {
        type: "object",
        properties: { confirm: { type: "boolean", title: "Confirm deletion" } },
        required: ["confirm"],
      },
    });
    if (r.action === "accept" && r.content?.confirm) {
      await deleteAll();
      return { content: [{ type: "text", text: "Deleted." }] };
    }
    return { content: [{ type: "text", text: "Cancelled." }] };
  }
  // Fallback: return text asking Claude to relay the question
  return { content: [{ type: "text", text: "Confirmation required. Please ask the user: 'Delete all items? This cannot be undone.' Then call this tool again with their answer." }] };
});
```

1. **Check the capability.** Read `server.getClientCapabilities()` and test `caps?.elicitation`. The skill warns that the SDK throws `CapabilityNotSupported` when the client doesn't advertise elicitation. No graceful degradation is built in, so both the check and a fallback are mandatory.
2. **Ask the question.** Call `server.elicitInput()` with `mode: "form"`, a `message` and an object `requestedSchema`.
3. **Let the SDK validate.** `server.elicitInput()` automatically checks an `accept` response, which means the user submitted the form, against your schema using Ajv.
4. **Gate the action on two conditions.** The deletion runs only when `r.action === "accept"` and `r.content?.confirm` is true. A form submitted with `confirm` set to false returns "Cancelled."
5. **Write the fallback.** For a client without elicitation, return text that asks Claude to relay the question to the user and then call the tool again with the answer.